**Reference Sheet: The Eight Tools of Firefox Control**

Firefox Control is an MCP (Model Context Protocol) server listed in the Claude marketplace, where its listing calls it privacy aware and describes it as a way to control Mozilla Firefox tabs, history and web content. Over a local MCP connection it gives AI assistants access to tab management, browsing history, page search and webpage text content. It exposes eight tools, grouped below by the area that each tool's name points to.

| Area | Tools |
|---|---|
| Tab management | `open-browser-tab`, `close-browser-tabs`, `get-list-of-open-tabs`, `reorder-browser-tabs`, `group-browser-tabs` |
| Browsing history | `get-recent-browser-history` |
| Webpage text content | `get-tab-web-content` |
| Page search | `find-highlight-in-browser-tab` |

Going by the names, tab management is the largest group, with five of the eight tools. They cover opening a tab, closing tabs, listing the open tabs, reordering tabs and grouping tabs. History, page text and page search have one tool each.

The names are easy to confuse because singular and plural forms are mixed. The tools `open-browser-tab` and `find-highlight-in-browser-tab` end in the singular "tab", while `close-browser-tabs`, `reorder-browser-tabs`, `group-browser-tabs` and `get-list-of-open-tabs` end in the plural "tabs". Three names begin with `get-`: `get-list-of-open-tabs`, `get-recent-browser-history` and `get-tab-web-content`.